Anthropic's CDN (content delivery network) has different visibility on different hops of a Claude Enterprise MCP tunnel. Between a member's app and Anthropic, it can read tool arguments and tool results. It can also read credentials you send to Anthropic, for example a token for your MCP server or an OAuth client secret. Between Anthropic and your proxy, the tunnel's TLS session applies, so a CDN that only forwards or logs the traffic can't read the requests or the credentials inside them. That protection doesn't extend to a compromised CDN.